# Briefing: how Anthropic's business development team manages its Claude skills

**Background.** John Albert, a business development rep at Anthropic, described in an August 7, 2026 article how his team runs inbound and outbound sales work through Claude. Much of the repetitive work is set up as skills (reusable workflows, such as one that scans an inbox and drafts replies) and as scheduled tasks. Albert wrote that these skills, the scheduled tasks and the context the team has curated together turn Claude into "an always-on business development partner." Three of his recommendations concern how the skills are shared and maintained.

**Where shared skills live.** The team keeps its most-used skills in a shared plugin. A skill is promoted there only after the team establishes that reps use it consistently in their daily work. Albert advises other teams to share skills across the team as well.

**How shared skills are scoped.** Reps differ in their segments, their books (the sets of accounts they work) and their workflows. For that reason the team keeps shared skills general enough to adapt instead of fitting them to one person's routine, and Albert recommends the same practice.

**How skills improve.** Albert advises writing feedback back into the skill itself. A rep who dismisses a hook or corrects a draft should have Claude record the reason in the skill, so that it doesn't make the same mistake again. His team's Salesforce skill follows this pattern: when Albert edits or rejects a proposed update, the skill records why.